Two of three payment systems provide data when a sample agency's 2024 contractor payments are gathered for 1099 preparation. Vendor names, totals paid, 1099 eligibility and EIN/SSN status come out of QuickBooks, while goods & services payments sent over the year come out of PayPal. Because Stripe has no connection, it is left out. These are the inputs in Step 1 of the year-end 1099 worked example, which belongs to the tax-season-organizer skill in Anthropic's Small Business plugin.